A credit team lead oversees a book of loans that come up for renewal one after another. She keeps her best prompts in a notes file and pastes them in for each borrower, sometimes skipping a step.

Renewal underwriting runs the same loop every cycle: pull financials and peer spreads through the S&P Global connector, check ratios against policy, flag mismatched assumptions, update the spread in Claude for Excel, and draft the memo in Claude for Word. That repetition makes it a fit for a skill, which preserves the steps for reuse.

The timing is after a success. Once the workflow has worked for one deal, she asks Claude to save it as a skill. The next renewal in the portfolio then follows the same steps, with the credit decision still hers.